"credential injection temporarily unavailable; retry the request" and "injection capacity exceeded; retry the request" are HTTP 503 reasons in Claude Tag's federated agent access. They mean something was briefly unavailable. Anthropic's identity service, your cloud provider's token exchange, or your authorization server answered with a server error (5xx) or 429, or timed out. A failure moments earlier may also still be in backoff, or your organization may have reached its limit on new identity tokens.